A photo-editing plugin vendor has Claude test its toolbar by clicking buttons on a virtual desktop. Now and then a click lands on empty space, and the logs show coordinates with no hint of why they were chosen.

With the computer use tool, Claude might make mistakes or hallucinate when it outputs specific coordinates for an action. Summarized thinking, a summary of the model's reasoning returned in the response, can help a developer follow that reasoning and identify potential issues.

It has to be requested. The models that support the `computer_toolset_20260801` toolset, such as Claude Opus 5.5, omit thinking text by default. The fix is to set this field on the request's thinking configuration:

```
display: "summarized"
```

With the summary logged beside each `left_click` call, the vendor can compare the model's stated reasoning with the coordinates it sent.